`browser_toolset_20260801`, Anthropic's browser use tool, changes how an agent gets information from a web page. With this client toolset the agent reads the page directly, instead of working from pictures of a whole desktop. Anthropic frames this benefit for agents that only need the web, and the reading happens in a browser that the developer's application hosts.